Startup timings look wonderful in a weather-data analysis tool. Its developer measures how long the create call takes, labels the figure "container boot time", and plans to quote it to the team.

The label is wrong. Claude Managed Agents is a hosted service in which Anthropic runs the agent loop and provisions a sandboxed container per session for the agent's tools (or a developer's own worker runs them, with a `self_hosted` environment). A session is one run. The call `sessions.create()` resolves the session's resources, which is why a bad file or repository mount shows up there before tokens are spent. It does not, by itself, provision the sandbox.

The measured figure therefore describes session creation only. After creation, the tool opens the event stream, sends the kickoff (`user.define_outcome` or `user.message`), and follows the run through its events without treating the returned session as a live container.